Commitments of 10,000 to 50,000 people per firm marked the largest Claude certification cohorts that Anthropic listed on July 23, 2026. At 10,000 each were Infosys, TCS and Cognizant (developers and engineers). Deloitte and KPMG stood at 15,000 apiece, and Capgemini, DXC and UST at 20,000 apiece. PwC's figure was 30,000, and Accenture's was 50,000, spread over foundational, technical and specialized tracks. Anthropic presented these as the commitments of the Claude Partner Network's Global Premier partners.